**Checking whether a machine uses `first-wins` or `merge`**

Telemetry showing `"first-wins"` for a Claude Code session can mean either that Claude Code read that value for `managedSourcesBehavior` or that no source set the key at all. The only other possible reading is `"merge"`. Administrators find this value in the `managed_settings.source_behavior` attribute, which Claude Code v2.1.274 and later include on the `claude_code.managed_settings_resolved` OpenTelemetry event.